The developer of a gym scheduling assistant wants to change, once and without writing code, where her workspace's Claude requests are permitted to run and where they run when a request states no preference.

The Claude Console has a Data residency page for these two workspace settings, the allowed inference geos and the default inference geo:

1. Go to `platform.claude.com/data-controls/residency`. If the **Data controls** page opens, find its **Data residency** section.
2. Select the workspace from the dropdown beside the **Data residency** heading.
3. Under **Inference geo**, pick the allowed geos from **Allowed** and the fallback geo from **Default**.
4. Click **Save**, then click **Confirm**.

If the menus are missing or disabled, her role might not allow the change, and an organization admin can make it for her. On Claude Models on Google Cloud (Anthropic managed), the Console shows both settings as read-only because they are not configurable there.